How many tokens went in and how many came out? For a Claude API request that has already completed, the response object answers both questions exactly. A Python script that logs consumption after each call made with the Anthropic Python SDK only needs the `usage` property of the returned message. Printed, it looks like `Usage(input_tokens=25, output_tokens=13)`.

```python
from anthropic import Anthropic

client = Anthropic()

for question in ["What is SSE?", "What is JSON?"]:
    message = client.messages.create(
        max_tokens=1024,
        messages=[{"role": "user", "content": question}],
        model="claude-opus-5-6",
    )
    print(question, message.usage)
```